**What does an uploaded file look like to my hook server? Base64 somewhere?**

Not in a prompt frame, the request that Inference hooks (Claude Enterprise only) send before inference starts. A prompt frame never holds raw attachment bytes. Your AI security server gets an `attachment` block:

```json
{
  "type": "attachment",
  "file_name": "q2-report.txt",
  "media_type": "text/plain",
  "size_bytes": null,
  "text": "Q2 revenue grew 14% quarter over quarter..."
}
```

`file_name` is the original name or path, and `size_bytes` is the original file's size. `text` carries text content when it is available, such as extracted document text, an audio transcript, or link metadata. Any of these four fields can be `null` when unknown. An image, for example, has `file_name` and `text` set to `null`.